General availability has not been reached on any model for event notifications about Claude Managed Agents sessions. Whether an agent runs on `claude-sonnet-4-6`, `claude-mythos-5-1` or another supported model, the feature that sends events like `session.budget_reached` to a registered HTTPS endpoint is labeled beta. That feature is Managed Agents webhooks. Picking a newer or older model has no effect on the label, because webhooks are in beta on every model.